**Our tools have cryptic names like `op_17`, though the parameters are well documented. Can Claude's tool search find them at all?**

It can, because the name is only one of four things searched. When Claude uses the tool search tool on the Claude API, the search runs over tool names, tool descriptions, argument names, and argument descriptions in your catalog. Take this deferred definition:

```json
{
  "name": "op_17",
  "description": "Look up an order",
  "input_schema": {
    "type": "object",
    "properties": {
      "invoice_id": {"type": "string", "description": "Billing reference number"}
    }
  },
  "defer_loading": true
}
```

Here `op_17`, "Look up an order", `invoice_id`, and "Billing reference number" are all searchable text. The tool search tool is available on Claude 4.5 and later models.